**I keep sending Claude the same long document with different questions. Does it really process the whole thing from scratch every time?**

It doesn't have to. Prompt caching in the Claude API stores the computational work done on your messages so that follow-up requests can reuse it. Your first request writes that work to the cache, and later requests read from the cache instead of reprocessing the same content, which makes them both faster and cheaper.

The benefit applies only when you repeatedly send identical content. You mark the part to cache with a cache breakpoint, a `cache_control` field on a block, and everything up to and including that block must match on the next request. By default the cache lives for 5 minutes.